**Avoiding guessed field names when working on the road trip planner**

So that SDK calls use real field names instead of guesses, Claude is directed to load the Managed Agents API reference (agents, environments, sessions, events, vaults, credentials, webhooks) by invoking `/claude-api` before anything else. The key signups, provisioning step and debugging table come afterward, from `skill.md`, which Claude goes through with the user in sequence. These two steps apply whenever someone wants to set up, run or debug the road trip planner, and they are written in that quickstart's `CLAUDE.md` in anthropics/claude-quickstarts.